**Which Compliance API routes give me sessions from users' machines, and what permission does my key need?**

Those are called local sessions, and Claude Enterprise organizations reach them through three endpoints:

```
GET /v1/compliance/apps/sessions/local
GET /v1/compliance/apps/sessions/local/{session_id}
GET /v1/compliance/apps/sessions/local/{session_id}/messages
```

The first lists session metadata. The second retrieves the metadata of a single session. The third, ending in `/messages`, returns that session's transcript: the user prompts, assistant responses, and tool calls and results. Your Compliance Access Key needs the `read:compliance_user_data` scope for all three. An Admin API key (`sk-ant-admin01-...`) does not work here and gets 403 Forbidden.